A code review at a golf course management company stops on one line. The author is storing the tee-time service's token so that Claude can use it from Slack, and has put the bare token in as the header value, reasoning that a credential type named `bearer` implies the prefix.

The reviewer is right to flag it. In a `bearer` credential on a Claude Tag Bundle, each header's `value` is written out whole, including any scheme. The tee-time service uses the Bearer scheme in `Authorization`, so the value is `Bearer <secret>`. The corrected Python argument to `client.beta.organization.claude_tag.bundles.credentials.create` is:

```python
auth={
    "type": "bearer",
    "headers": [{"name": "Authorization", "value": f"Bearer {secret}"}],
},
```

The Claude Tag API, a beta for Claude Enterprise organizations only, doesn't try the secret against the service, so creating the credential wouldn't have exposed the mistake.